**Fetching a Claude API compliance review notice with curl**

*Q: Can someone give me a command I can paste into a terminal to look at one review notice? I don't want to set up a whole project for this.*

curl is enough. Set `NOTICE_ID` to the notice's ID (`rvn_...`) and `ANTHROPIC_API_KEY` to your key; an Admin API key with the `read:compliance_review_cases` scope can make this call. Then run:

```bash
curl https://api.anthropic.com/v1/compliance/review/notices/$NOTICE_ID \
    -H 'anthropic-version: 2026-10-21' \
    -H "Authorization: Bearer $ANTHROPIC_API_KEY"
```

This calls Get Review Notice, in the beta Compliance review part of the Claude API, and on success prints a JSON `BetaComplianceReviewNotice`, which is Anthropic's message to your organization. A 404 comes back either when the notice doesn't exist or when the key can't list it.